`ca_ttl` is the SPIRE CA schedule, 24 hours by default, and SPIRE's JWT signing keys rotate on that same schedule unless configured otherwise. This matters for Claude API Workload Identity Federation when the federation issuer holds an inline JSON Web Key Set (JWKS) instead of a discovery URL, because every rotation calls for an update. The new key goes in before workloads begin presenting it. A superseded key comes out once the tokens it signed have expired, because Anthropic keeps trusting any stale key left inline indefinitely.